Opus is the largest model family supported by Claude Managed Agents (beta), with seven IDs: `claude-opus-5-6`, `claude-opus-5-5`, `claude-opus-5`, `claude-opus-4-8`, `claude-opus-4-7`, `claude-opus-4-6` and `claude-opus-4-5-20251101`. Sonnet has four: `claude-sonnet-5-6`, `claude-sonnet-5-5`, `claude-sonnet-5` and `claude-sonnet-4-6`. Mythos also has four: `claude-mythos-5-2`, `claude-mythos-5-1`, `claude-mythos-5` and `claude-mythos-preview`. Fable has three: `claude-fable-5-2`, `claude-fable-5-1` and `claude-fable-5`. Haiku has two: `claude-haiku-5-5` and `claude-haiku-4-5-20251001`.